`delta.thinking` and `delta.text` are the fields that hold streamed content when the Claude API streams a thinking summary. A delta is the increment found in `event.delta` on a `content_block_delta` event. One of type `thinking_delta` stores summary text in `delta.thinking`, and one of type `text_delta` stores answer text in `delta.text`. Python code picks the right field by checking `delta.type`:

```python
delta = event.delta
match delta.type:
    case "thinking_delta":
        print(delta.thinking, end="", flush=True)
    case "text_delta":
        print(delta.text, end="", flush=True)
```